**Q: Can someone give a concrete example of an app built as a Claude workflow? The abstract descriptions aren't clicking for me.**

Picture an "Image to CAD" application. A user drags and drops an image of a metal part, such as a bracket, onto a web page, and the app creates a STEP file from it. STEP is an industry standard format for 3D models.

It counts as a workflow because a workflow is a series of calls to Claude that follows predetermined steps, and this app runs that way: Claude describes the object in the image, Claude models it with the CadQuery library, the model is rendered, and Claude grades the rendering against the original image.